A 0.38% increase in output quality and length was associated with each 1% increase in the length of the input context, and this association held steady across tasks. Complex tasks, in particular, needed disproportionately more context to be carried out well. These results belong to the 2025 Economic Index, in which Anthropic analyzed over 3.5 million anonymized Claude conversations.